**Can I give Claude a cleanup task in Slack and have it keep me posted on the PR, or is that two separate requests?**

One message covers both. Claude Tag, which lets you work with Claude from Slack, accepts a request that hands off a code change, states a definition of done (the conditions that mark the task finished), and asks Claude to subscribe to the pull request it opens. Name the repository, which an admin must have granted to the channel:

```text wrap theme={null}
@Claude in acme/data-pipeline, the deprecation warnings in the export module still reference the removed legacy-dates option. Remove the stale warnings and open a draft PR. Done means CI is green and the PR links back here. Then subscribe to your own PR, and when CI finishes or a review arrives, post here and tag me if anything failed.
```

Claude opens the draft and then follows it.